When a film production wraps, the scheduling tool's developer has to decide what happens to the agent's notes on locations and crew calls. The producers might want to look back at them, or might want them gone.

Claude Managed Agents offers two exits for a memory store (beta), the container that holds an agent's notes across sessions. Archiving keeps the store but makes it read-only and blocks attaching it to new sessions. In Python, with `store` as the production's store:

```python
client.beta.memory_stores.archive(store.id)
```

No unarchive operation exists, so an archived store can't go back into service for a sequel. Deleting goes further: `DELETE /v1/memory_stores/{memory_store_id}` permanently removes the store, every memory in it and all of its versions, the snapshots recorded at each change. Archive suits looking back, and delete suits having nothing left.